**Why a full model ID escapes `Agent(model:opus)` in Claude Code**

When Claude passes a full model ID to the Agent tool, the rule `Agent(model:opus)` doesn't apply, whereas a call using the alias `opus` does match. The reason is that Claude Code checks parameter rules, written `Tool(param:value)`, against Claude's input exactly as sent, ahead of normalization. Denying a skill is an exception: its display name, alias, or any other of its names is caught by a `Skill(skill:<name>)` deny rule.